# Questions and Answers: Gateways and Skills in a Claude for Office Bootstrap Response

A bootstrap endpoint is an HTTPS service, hosted by an administrator, that returns per-user JSON to the Claude for Office add-in. These answers follow the `bootstrap` command of Anthropic's claude-for-msft-365-install plugin.

**Can one user get different cloud settings?** Yes. The manifest's cloud config keys, including `gateway_url`, `gateway_token`, `aws_role_arn` and `gcp_region`, keep their names and meanings when returned per user.

**What must accompany `gateway_api_format: "vertex"`?** Both `gcp_project_id` and `gcp_region`, returned alongside it or set at a lower layer. The add-in builds them into the path of the Vertex `:rawPredict` URL. Choosing `"bedrock"` requires nothing further.

**Why would a header in `inference_headers` never arrive?** There are two documented reasons. The object applies only to requests sent to `gateway_url`, so direct cloud connections ignore it. Reserved names are also dropped: `Authorization`, `x-api-key`, `Content-Type`, `Host`, `Content-Length`, `User-Agent`, `Cookie`, and anything matching `anthropic-*`, `x-amz-*` or `x-goog-*`. Other headers pass through opaquely, usually as cost-allocation tags.

**What does a `skills` entry contain?** It has a `name`, an optional `description` for the skill picker, and either `content` or `url`:

```json
{
  "name": "deal-memo",
  "description": "Draft a deal memo from a term sheet",
  "url": "https://yourbucket.s3.amazonaws.com/skills/deal-memo.zip?X-Amz-..."
}
```

**Should a skill be inline or linked?** Base64 `content` is simplest for small text-only skills. A `url` suits zips with images, or cases where base64 bloats the response. It must be presigned (S3, GCS or Azure SAS), since the add-in issues a bare GET with no auth headers.

**Does the format need declaring?** No. With either field, the add-in sniffs whether the bytes are a zip bundle with `SKILL.md` and assets or raw `SKILL.md` text.